Players of a text-adventure game complain that some turns lag, and the studio wants each Claude call to appear in the same traces as its database and cache operations. An engineer starts sketching manual instrumentation for every call site.

The Anthropic Python SDK supports OpenTelemetry tracing, so that sketch can be set aside. The condition is that the application registers an OpenTelemetry tracer provider. Once a provider is registered, the SDK emits a span, the record of one operation in a trace, for each request that it sends to the Claude API.

The studio's work is therefore to register the provider in the game server and then send the spans to its observability platform. Anthropic's guide "Set up OpenTelemetry with the Anthropic SDK" explains how to get the spans to that platform.